**Worked example: assigning roles at a project kickoff**

Lesson 2 of Anthropic's article "Building effective human-agent teams" (June 24, 2026) holds that every human and agent gets a defined role with the right tools for the job. The sequence below follows an illustrative project through the steps the article describes.

**Starting point.** The team shares one roster, one set of artifacts and one working space. Each agent has its own credentials, skills and tool access.

**Kickoff.** The humans chat with the agents to work out which roles to assign and how everyone will work together. Using the article's own examples, one agent owns data analysis, a second holds and enforces the design standard, and a third runs research synthesis.

**Delegation.** With jobs clear, an agent might spin up other agents so that specific tasks go to agents with the right memory and appropriate access.

**Tooling.** Each agent needs every tool its job requires. The data analysis agent might need BigQuery, and an agent doing QA might need the Playwright MCP.

**Human roles.** The people often work in the agents' threads while keeping the roles only humans can hold, which brings human judgment to the most important decisions.

**Check against Anthropic's practice.** The team should now have an agreed-upon task set, shared threads where anyone can resume another's work, the right tools for each job, and descriptions of the agents' roles and scopes.

Skipping role definition has a cost, according to Anthropic: people run fleets of personal AIs on the side, duplicate work and fracture context. A multiplayer agent, one that serves many humans at once, can instead track metrics a single time so that all see the same numbers.